Cutting tokens by filtering web search results with code is possible for Claude on Google Cloud only under one of the two management arrangements. Where Google manages the offering, the sole version is basic `web_search_20250305`, which loads every result into the context window. Dynamic filtering, the code-based approach of `web_search_20260209` and newer versions, is available through Claude Models on Google Cloud (Anthropic managed).